**Limiting the models shown in a local Code tab session**

The models a user sees in a local session of Claude Desktop's Code tab are the ones their account has access to. An administrator who configured Claude Code's `modelPicker` key won't see it shape this list, although the terminal keeps honoring that key. Narrowing the choices in the Code tab calls for a different setting, which is `availableModels`.